**Setting effort per message or switching thinking off on Google Cloud**

Changing effort for an individual message means using a beta feature, per-message effort, whereas effort itself isn't marked beta. Task budgets, thinking titles and progress updates also have the beta label. Switching thinking off does not, and neither do fast mode or the four thinking types: preserved, interleaved, extended and adaptive. All of them are Messages API features of Claude Models on Google Cloud (Anthropic managed), through which a Google Cloud project calls the Anthropic-run Claude API. Each feature's page names the Claude models that support it.